`GET /v1/sessions`, the endpoint that lists Claude Managed Agents sessions, gained backward pagination on June 30, 2026. Its responses began to include a second cursor, `prev_page`, alongside `next_page`. A cursor is a value that marks a position in the list. Sending the `prev_page` value in the `page` parameter of the following request returned the previous page of sessions.